**Briefing: the LaunchNotes plugin in the Claude marketplace**

LaunchNotes is one of the plugins listed in the Claude plugin marketplace, and its page is at claude.com/marketplace/plugins/launchnotes. The entry carries the label "Anthropic verified". Its stated purpose is to bring LaunchNotes into a user's AI assistant.

The listing describes the plugin in one sentence: "Bring LaunchNotes into your AI assistant — draft your announcements, turn feedback into roadmap items, and recap how your launches land, in your own voice."

That sentence names three jobs. The first is writing, since the plugin is said to let users draft their announcements. The second is conversion, in which feedback becomes items on a roadmap. The third is review, meaning a recap of how the user's launches land. After the three jobs comes the phrase "in your own voice", which is how the listing characterizes the results. These capabilities are the listing's own claims about the plugin.

Below the description, the LaunchNotes page also has an entry labeled "Plugin source", followed by the words "View source".